Two ceilings, 1,568 pixels for the longer side and roughly 1.15 megapixels overall, can be met with one multiplier used on both dimensions. The Python below takes the smallest of three values, so a screen that already fits keeps its size:

```python
import math

width, height = 1512, 982
scale = min(1.0,
            1568 / max(width, height),
            math.sqrt(1_150_000 / (width * height)))
scaled_width = int(width * scale)
scaled_height = int(height * scale)
```

The screenshot is resized to `scaled_width` by `scaled_height` before it goes to the Claude API. These numbers are the computer use screenshot limits for models that precede Claude Opus 4.7.